A general counsel preparing board materials asks why the company's AI rules, revised only recently, already need another look when other policies last much longer.

The policy-monitor skill in the ai-governance-legal plugin, from Anthropic's claude-for-legal repository, gives its own reasoning. It holds that AI policies drift from practice faster than almost any other policy document. The field moves quickly, use cases multiply, and each approved AI impact assessment (AIA) or triage result is a new commitment that the policy may not have caught up with. The skill catches this drift either by crawling the outputs folder weekly or by answering a direct question about something the company is about to start doing. Whichever mode the general counsel uses, the skill describes its output in the same words: "here's the gap, here's the suggested language."